**Our proxy validates `X-Cma-Extension-Interface`. Does 0.20.0 affect that?**

*A proxy sits in front of the policy engine that authorizes our self-hosted Claude Managed Agents users, and it only lets one version through in that header.*

Yes, loosen that check before you upgrade the servers. The old release works with `auth.server/authorizer@v1`, and 0.20.0 uses `auth.server/authorizer@v2`. Whatever inspects the `X-Cma-Extension-Interface` header has to accept both versions.

Look in two places, because either your authorization service or its proxy may be doing the check. The step applies only to deployments where your own authorization service controls access in place of the built-in roles and something checks that header.